**How are keyboard shortcuts, like save or switching windows, written when a tool call in the Claude Messages API presses keys on a computer?**

Key presses go through the `key` action of the `computer` toolset. The call is a `ComputerKeyToolUseBlock` with `name: "key"`, and its input is a `ComputerKeyInput` object. The action presses a single key or a key combination on the keyboard. A combination is one string in the `text` field, with "+" joining the modifiers to the key. Valid examples include "ctrl+s", "alt+Tab" and "ctrl+shift+Escape", and the last of these shows that more than one modifier can come before the key. The input for the first looks like this:

```json
{ "text": "ctrl+s" }
```